**Allow all trusted apps to install** (`ApplicationManagement/AllowAllTrustedApps`) is the Windows policy to review before rolling out the `.msix` package of Claude Desktop on third-party (3P). Windows policy must allow trusted app packages to install from outside the Microsoft Store, so a security baseline that configures this setting should have it enabled. Windows Developer Mode isn't required. Check this policy if provisioning the package fails with error `0x80073CFF`.